**Assistant turn in a tool loop**

"Assistant turn" covers more than a single API call when tools are involved. On the Claude API, it stretches from the user's question through every tool call and tool result until Claude gives its final answer. Anthropic's inventory agent tutorial, which uses `claude-opus-5-6` with adaptive thinking, shows this with the question "Will product MUG-7 sell out before a reorder lands?" Answering it takes three requests, and those three together make up one assistant turn.